**Shouldn't my CI just assert that `input_transformations` is empty? It goes red whenever a session switches Claude models.**

An empty-array assertion is too strict. After a model switch, entries with the reason `model_binding_mismatch` or `organization_binding_mismatch` are expected, so the build fails on things your code didn't cause. Fail only on `prefix_binding_mismatch`, the reason that says content before a thinking block changed. With a Python SDK `response` from `client.beta.messages.create`, sent with the beta `thinking-binding-controls-2026-08-01` and `thinking.block_binding.prefix_mismatch_behavior` set to `"drop_block"`:

```python
entries = response.input_transformations or []
for entry in entries:
    if entry.type == "thinking_dropped":
        assert entry.reason != "prefix_binding_mismatch", entry.path
```

This check passes over the model and organization entries and still catches thinking blocks that the Claude API dropped because the prefix differed.